A forced `tool_choice` overrides the usual pattern of adaptive thinking in the Claude Messages API. Ordinarily, in a tool loop, Claude can think before the first call, after any result, or not at all. When `tool_choice` forces a call, the response starts with that call and carries no thinking, even with adaptive thinking enabled. Forced tool use is also rejected by some models.